**Connecting Claude to a server that uses a fixed API key instead of OAuth**

Not every remote MCP server has users sign in through OAuth; some check one fixed API key or token. To add such a server to Claude as a custom connector, the credential is entered a single time by whoever adds it, and it then travels in a request header with each call Claude makes. This approach is request header authentication, identified as `static_headers`, and customers on Free, Pro, Max, Ultra, Team, and Enterprise plans can use it.